A support lead at an events company is sorting complaints about the Zoom meetings embedded in the company's portal. Some attendees say that they get an error moments after clicking join. Others say that the meeting loads on one attempt and not on the next.

The decision tree in the Meeting SDK runbook of the Zoom plugin, part of Anthropic's knowledge-work-plugins repository, treats these as separate symptoms. A join that fails quickly points to a signature payload mismatch or an expired signature. The signature is the value generated on the server for the Zoom Meeting SDK join, and the `meetingNumber` and `role` in its payload must match the join request.

Intermittent load issues point elsewhere, to cross-origin isolation (the COOP/COEP setup) or to interference from a browser extension. The lead can sort the first group toward the signature endpoint and the second toward browser setup.